**`zoom` images count toward the request's image total**

`zoom` is a member of the browser use toolset (`browser_toolset_20260801`) on the Claude API, and the images in its results are counted together with screenshots. The count covers results from earlier turns of the conversation as well as the latest one. When the request holds more than 20 images, a stricter per-image limit replaces the ordinary one, and any `image` above it draws an `invalid_request_error`. Toolset images aren't downscaled by the API, so the application must size them to fit.